An event-planning service written in Go has a working weather tool, stored in `weatherTool`. The developer now needs to connect it to Claude, choose a model, and put a ceiling on the number of loop iterations.

The beta tool runner in the Anthropic Go SDK is created with `client.Beta.Messages.NewToolRunner`, which takes the tools and a params struct:

```go
runner := client.Beta.Messages.NewToolRunner(
    []anthropic.BetaTool{weatherTool},
    anthropic.BetaToolRunnerParams{
        BetaMessageNewParams: anthropic.BetaMessageNewParams{
            Model:     "claude-opus-5-6",
            MaxTokens: 16000,
            Messages: []anthropic.BetaMessageParam{
                anthropic.NewBetaUserMessage(anthropic.NewBetaTextBlock("What's the weather in Paris?")),
            },
        },
        MaxIterations: 5,
    },
)
```

The nesting is the part to get right. Request settings (`Model`, `MaxTokens` and `Messages`) sit inside `BetaMessageNewParams`. `MaxIterations` sits beside that field, directly on `BetaToolRunnerParams`, and 5 is an example value. Tools travel separately as the first argument, a slice of `anthropic.BetaTool`, even when there is only one.